**My command doesn't write any files, so why does Claude Code refuse to start it when the disk is full?**

Claude Code needs disk space for its own purposes: the output of every Bash and PowerShell command goes into a file under its temporary directory. When the volume holding that directory is full, or your quota on it is used up, the capture file can't be created, so the command never starts. Claude reads a result that begins like this:

```text
The command was not started: this computer's disk is full (ENOSPC) on the volume holding /tmp/claude-501 (Claude Code's temporary directory)
```

Nothing ran in this case. Free up room on that volume, or restart Claude Code with `CLAUDE_CODE_TMPDIR` set to a directory on a different volume, and retry.